Next week a gym chain opens a new branch, and Lucía, who handles its social accounts at an agency, needs announcements lined up on several networks. She wants to know whether she can prepare them while working in Claude.

With the Abency plugin from the Claude marketplace, users create and schedule social media posts from Claude in natural language. Abency's listing names five networks: Facebook, Instagram, LinkedIn, TikTok and YouTube. If the gym's accounts are on those networks, Lucía's campaign falls within what the plugin describes, and she would not need to open a dashboard. Three entries in Abency's tool list concern posts:

```
create_post
delete_post
get_post_status
```

Because Abency handles all of an agency's brands through a single connection, the same link to Claude would also serve Lucía's other clients.